**Handover note: keeping a Ruby worker on Claude Opus 4.6 through Amazon Bedrock**

You are taking over a background worker that sends jobs to Claude Opus 4.6 on Amazon Bedrock's `bedrock-runtime` endpoint using Anthropic's Ruby SDK. Three things deserve your attention.

**The Gemfile.** The base setup is two lines:

```ruby
gem "anthropic", "~> 1.0"
gem "aws-sdk-bedrockruntime"
```

A similarly named gem, `aws-sdk-bedrock`, is absent on purpose. It is AWS's Bedrock client, and Anthropic's example for listing available models needs it. Our worker never lists models. Should you want to run that example, add `gem "aws-sdk-bedrock"` next to the runtime gem rather than in place of it.

**The version constraint.** Please leave `"~> 1.0"` where it is. The newest Anthropic SDK attaches API version `2026-10-21` to requests by default, and it does so through Bedrock as well. Claude models numbered 4.6 or lower don't support that version on Bedrock, so a request carrying it can come back with a 400 error. While we call such a model, the SDK stays on the version we run today, pinned in the place where it gets installed, so that a later install doesn't upgrade it.

**Your own machine.** You need an AWS account with programmatic access already configured. Install the AWS CLI at version `2.13.23` or newer. Then set credentials with the AWS configure command, or open **Command line or programmatic access** in the AWS dashboard and follow the directions in the modal window. Confirm that they work before you run the worker:

```bash
aws sts get-caller-identity
```